**VS Code on Windows says it could not locate the Claude CLI on PATH, though I'm fairly sure I installed Claude Code. How can I tell what's wrong?**

Open a new PowerShell window outside VS Code and run:

```text
where.exe claude
```

If no path prints, the Claude Code CLI isn't on your PATH, and you need to add its install directory. If a path does print, the entry comes either from your PowerShell profile or from a PATH change that VS Code hasn't picked up yet. For the first case, set the entry as a user or system environment variable, because the Claude Code extension doesn't run your profile. For the second, restart VS Code, since the extension checks the PATH captured at startup.